**Decision guide: does the Render plugin match the job?**

The questions below compare a project's needs with what the Render plugin, found in the Claude plugin marketplace on claude.com, says it offers.

*Does the application run on Render, or will it?* Every task named for this plugin is tied to Render. The marketplace entry sums up its scope in one sentence: "Deploy, debug, and monitor applications on Render."

*Which stage of work is involved?* Three are named. Getting an application deployed is one, tracking down its faults is another, and monitoring it is the third.

*Does the project use a render.yaml file?* If so, one component applies directly, because the plugin contains a hook whose job is validating render.yaml.

*Is a connection to Render's MCP server wanted?* The Render MCP (Model Context Protocol) server is part of the package, and it arrives already configured over OAuth, the authorization standard.

*What else comes with it?* Beyond the hook and the server, the plugin supplies skills, a single agent and slash commands, meaning commands that begin with "/".

*Can the code be inspected first?* The marketplace page carries a "View source" link for the plugin next to its install option.

Taken together, the plugin's listed contents are skills, an agent, slash commands, the render.yaml validation hook and the OAuth-preconfigured Render MCP server, and its listed uses are deployment, debugging and monitoring of applications on Render.